Consider two members of a company's Claude organization, its organization account with Anthropic. One has the Admin role and the other has the Billing role. Claude Platform OAuth, a beta service, puts both under one word, since either role is enough: each of them is an administrator. The definition holds for Claude Platform OAuth alone and doesn't carry over to other contexts.